**Briefing for advisors: what alts-brief may ask of you**

Alts-brief is a skill in Anthropic's Claude for Financial Advisors plugin that prepares a household's alternative-investments brief alongside its liquid book. Most routing needs no input, since every alts platform read goes out as a matter of course. The skill leaves a few points to you.

**Choosing the book of record.** If tools exist for more than one of Orion Connect, Envestnet and Addepar, Claude is told to let the alts reads identify the household, settle any `IDENTITY MISMATCH`, and then ask you once which platform is the book of record for the liquid book and IPS target. Only the platform you name is read for that step.

**Saving your choice.** Claude cannot write your settings, and the skill bars it from offering to or saying it has. It begins its reply, ahead of its first read to your chosen platform, with wording for you to paste into Settings → General → Instructions for Claude:

"For the [household] household, treat [system] as the book of record for the liquid book and IPS target. Don't ask me to choose again for this household."

**Covering an unconnected platform.** When all reads for a step return `NOT CONNECTED`, the Connector Placeholder Convention applies, and Claude offers you the manual fallback itself because its subagent is not part of the conversation. When at least one read for the step answered, the brief uses that data and shows no placeholder sentence or pending row for the missing platform. You will see its status under Sources, and the "For the advisor" part asks whether the household holds anything there, with an offer to add it from an upload or a paste.